Logging out and back in was supposed to bring the workspace question back, or so thought a developer of a parking-permit help desk. He ran `ant auth logout`, then `ant auth login`, and landed in the same Claude Console workspace as before.

This is how the `ant` CLI is designed. A profile, the name that a sign-in is stored under, keeps its organization and workspace for later sign-ins. A plain `ant auth logout` removes the active profile's stored credentials but leaves those two settings in place.

He has two ways to reach another organization or workspace. One is to sign in under a new profile, which is created if the name doesn't exist yet:

```bash
ant auth login --profile work
```

That first sign-in lets him select a workspace in the browser, and `work` becomes the active profile. The other is to change the existing profile's organization or workspace and sign in again.